**`OTEL_LOG_TOOL_DETAILS=1` and plugin names**

`OTEL_LOG_TOOL_DETAILS=1` makes the names of community-tier and third-party-tier plugins appear in two of Claude Code's OpenTelemetry events, the plugin loaded event and the plugin installed event.

```text
OTEL_LOG_TOOL_DETAILS=1
```

When it is not set, the loaded event puts the string `third-party` in `plugin.name` and `marketplace.name` for those tiers, and the installed event omits the name fields. Plugins from the official marketplace tier have their names reported in the loaded event either way. This applies to organizations exporting the events to their own backend.